**Annotated listing: the first request for a new end customer (Claude API, Python SDK)**

The lines below come from a tutoring product that runs on Claude and has just signed a school district. A user profile is the Claude API's record of one end customer. Registering the district lets a safety enforcement action apply to that district instead of to the vendor's whole Anthropic organization.

```python
profile = client.user_profiles.create(                      # (1)
    name="Riverside District",
    external_user_details={"reference_id": "cust-204"},
)                                                           # (2)
save_profile_id("cust-204", profile.id)                     # (3) the vendor's own function

message = client.messages.create(
    model="claude-opus-5-6",
    max_tokens=16000,
    messages=[{"role": "user", "content": "Explain long division."}],
    user_profile_id=profile.id,                             # (4)
)
```

1. This call is `POST /v1/user_profiles`, and it runs once, at signup. The response contains an ID that starts with `uprof_`.
2. No `access_type` appears. The district uses the vendor's product, so the default, `application`, is correct. If the district were buying API access from the vendor, the call would set `access_type="passthrough"`.
3. The vendor writes the ID to its own customer record. Creation isn't idempotent, so repeating step 1 is no way to look the ID up later.
4. `user_profile_id` attributes this request to the district. Over raw HTTP the same value goes in the `anthropic-user-profile-id` header. The other Claude SDKs and the `ant` CLI have the argument too, spelled in each SDK's own casing.

Line 4 belongs on every request made for the district, with the ID read from storage. A call that leaves it out is attributed to no customer, even though the profile exists.